To print only the first piece of text in a Claude reply from PHP, loop over the content blocks, skip anything that isn't text, and stop at the first match. Removing `break;` makes the same loop print all text blocks. In the Anthropic PHP SDK, the test that makes `->text` safe to read is the type guard `$block->type === 'text'`:

```php
foreach ($message->content as $block) {
    if ($block->type === 'text') {
        echo $block->text;
        break;
    }
}
```